"Request rejected" is all that a commercial print shop's setup wizard says when its first call for Claude Enterprise security results fails. The developer wants a specific hint for each cause.

The Compliance API Security posture endpoint uses the same error body as the rest of the Compliance API, so status and `error.type` can drive the hints:

- 400 `invalid_request_error`: `anthropic-version` is missing or invalid, the URL has a query parameter, or the Compliance API is not enabled for the parent organization. Correct what `error.message` names.
- 401 `authentication_error`: the key is missing, not recognized, or not a Compliance Access Key or Admin API key. Send a valid Compliance Access Key in `x-api-key`.
- 403 `permission_error`: usually the key lacks both `read:compliance_org_data` and `read:org_audit`. Use a key with either scope.

A well-formed request looks like this:

```bash
curl --fail-with-body -sS \
  "https://api.anthropic.com/v1/compliance/organizations/91012d09-e48b-438e-a489-1bebfd8fa6f9/security_posture" \
  -H "x-api-key: $ANTHROPIC_COMPLIANCE_ACCESS_KEY" \
  -H "anthropic-version: 2026-10-21"
```